"Don't let infrastructure slow down your agent build," Anthropic's article of December 14, 2026, cites an analysis that the company carried out earlier in 2026. Anthropic examined nearly a million tool calls made by agents on its public API. It found that almost half of them were for software engineering. Finance, sales and customer service each accounted for only a few percent of the calls.